The configuration interaction audit is stage 3 of the attack-surface-analysis skill in the Claude Security plugin for Claude Code. Its step 2 tells Claude to inventory eight kinds of security mechanism: authentication, authorization, transport security and certificate verification, cryptographic parameter selection, sandboxes and privilege dropping, input validation and strictness modes, resource and rate limits, and audit logging. Two things are recorded for each mechanism. One is its enforcement points, meaning the code locations where the check actually executes. The other is the set of protected handlers or resources that the check guards.